To have Claude summarize a local PDF from a Go program, start with the file's bytes and encode them as standard base64. One user message then holds two blocks: the document first, and the request about it second. In the Anthropic Go SDK for the Claude API, the encoded string goes in the `Data` field of `anthropic.Base64PDFSourceParam`, which is passed to `anthropic.NewDocumentBlock`.

```go
b64 := base64.StdEncoding.EncodeToString(pdfBytes) // pdfBytes: the PDF's bytes
msg := anthropic.NewUserMessage(
    anthropic.NewDocumentBlock(anthropic.Base64PDFSourceParam{Data: b64}),
    anthropic.NewTextBlock("Summarize this document"),
)
```